**Q: Our monitoring treats every non-200 from the Claude API as a failure and every 200 as a success. Will that catch requests blocked by Fable's safeguards?**

It won't. Until fallbacks are configured on the Claude API, a request blocked by the safeguards on Claude Fable 5.2, Fable 5.1, or Fable 5 returns a 200 response with a stop reason. The stop reason is what signals the block, so a check that looks only at the status code will count the blocked request as a success. Have your integration read the stop reason on each response as well.

If you want blocked requests answered by another Claude model, which is what a fallback does, you need to opt in and configure it. Automatic switching isn't active by default on the API.